**Is Claude's dependency map only for teachers?**

*I saw a colleague get Claude to chart the prerequisites in her course syllabus. I run onboarding for new hires, not a class, so I'm guessing that's an education-only thing?*

It isn't limited to syllabi. The same request works for anything you are putting in sequence where some items build on others, including an onboarding path, a training plan, or a reading list. Give Claude your list and ask which items depend on which. That wording asks for structure, so Claude responds with a graph that shows where the order has flexibility. As with a course, the result reflects Claude's reading of the dependencies, so compare it with what you know about your own program.